**Flashcards-to-socratic-drill routing in the law-student plugin**

The flashcards skill (`/law-student:flashcards`) in the law-student plugin of Anthropic's claude-for-legal repository hands repeatedly missed cards to another skill. Once a card has been wrong two or more times, Claude is to route it to `/law-student:socratic-drill`, the plugin's Socratic questioning skill, for verbal working-through. The skill's stated reason is that "flashcards aren't enough for concepts you don't actually understand."